# Four claims heard in a Claude security review, corrected

**"Our file checks see every upload."** That overstates the feature. File checks for Inference hooks, announced in beta for Claude Enterprise organizations on December 4, 2026, apply to some of the files that members upload on claude.ai. For those files, the organization's AI security server allows or denies the upload before it's stored.

**"With Enterprise Frontier Safeguards, no copy of a prompt exists anywhere."** A copy does exist. Enterprise Frontier Safeguards (EFS), launched in beta on November 23, 2026, is Zero Data Retention for eligible organizations using Claude's most capable models. Anthropic doesn't retain the prompts and responses, but encrypted copies called Sealed Safety Data go to a bucket in the customer's cloud account. The related belief that any workspace qualifies is also wrong: one on Anthropic-managed storage isn't on EFS, since Anthropic holds its Sealed Safety Data.

**"We would have to test our storage bucket ourselves to learn of a problem."** Anthropic checks a customer-owned storage bucket daily. Organization webhooks, which are in beta, gained two events on November 23, 2026: `external_storage.failed` for a failed check and `external_storage.recovered` for a bucket that passes again.

**"Finding active sessions means listing all of them."** The Compliance API's remote session list gained a way around that on December 3, 2026. Send `order_by=updated_at` with `updated_at.gte` or `updated_at.gt` to get only sessions with activity since a given time. A `project_ids[]` filter, added November 30, 2026, narrows the list to named projects. It accepts only IDs from the new projects experience, whose Compliance API coverage is in beta for Claude Enterprise organizations.